**The corrected key that seems to be ignored**

A developer building a sports-league scheduling agent has fixed his Claude API key in the `.env` file twice. His self-hosted Claude Managed Agents server still answers its readiness check with `not_ready`, and the failed check is still `upstream`, meaning that the Claude API rejected the key.

His shell holds an old key from another project. When the shell sets `ANTHROPIC_API_KEY`, Docker Compose uses that value in place of the one in `.env`, so his edits never reached the server.

He clears the shell's variable and then starts the stack, in the terminal that he uses for Compose:

```bash
unset ANTHROPIC_API_KEY
docker compose up -d
```

Now the key in `.env` takes effect. The terminal used for the `ant` CLI is different: there, `ANTHROPIC_API_KEY` deliberately holds the server API key, so Compose commands belong elsewhere.